Each semester, a school-timetable vendor needs an agent to do three chores: run the script that validates the schedule, save a new summary file, and change one room number inside an existing configuration file. The developer wants to know which abilities to switch on.

Three built-in tools of `agent_toolset_20260401` in Claude Managed Agents line up with those chores. `bash` executes bash commands in a shell session, so it runs the validator. `write` writes a file to the local filesystem, which produces the summary. `edit` performs string replacement in a file, so it swaps the old room number for the new one.

```json
{
  "type": "agent_toolset_20260401",
  "default_config": { "enabled": false },
  "configs": [
    { "name": "read", "enabled": true },
    { "name": "bash", "enabled": true },
    { "name": "write", "enabled": true },
    { "name": "edit", "enabled": true }
  ]
}
```

Here `read` is also enabled so the agent can view the configuration file.